**Running one tool call over two connections to debug an MCP App**

When every check fails to explain why an MCP App is invisible in Claude, comparing one tool call across two connections is the next step. This needs a Model Context Protocol (MCP) server that runs locally, for example via `claude_desktop_config.json`, and also speaks Streamable HTTP. A tunnel exposes it, with a risk: if the server has no sign-in, its tools are callable by whoever can reach that URL, so close the tunnel immediately after testing. The second connection is a custom connector, switched on in a chat. For Team and Enterprise organizations, adding it is an Owner's job.